**`sshHostAllowlist` and key exposure on SSH hosts**

`sshHostAllowlist` should list only SSH hosts that the organization trusts when Claude Desktop runs Code sessions over SSH on Claude Platform on AWS. Without a launcher, Claude Desktop passes the API key, or the key that the helper script prints, to the SSH host. The same user account on that host, or a root user, can get the key. For this reason, administrators should prefer a helper script that prints a short-term key.